**Different cache lifetimes for main turns and subagents**

One-hour cache writes cost more than 5-minute writes, so a Claude Agent SDK or Claude Code user may want the long lifetime in only one place. `ENABLE_PROMPT_CACHING_1H` can't make that distinction, since it covers every request. Separate controls can, and they override it; their allowed values are `5m` and `1h`. For your own turns and inline helpers, use the `promptCacheTtl` setting or the `CLAUDE_CODE_PROMPT_CACHE_TTL` environment variable. For requests outside that main conversation, including subagents, use `subagentPromptCacheTtl` or `CLAUDE_CODE_SUBAGENT_PROMPT_CACHE_TTL`.